A freelance developer, Priya, has inherited a half-built inventory app from a bakery supplier. It has no way for staff to sign in. The client wants Auth0, but Priya has never connected it to this app's framework and is unsure which of Auth0's software development kits (SDKs) fits.

The Auth0 plugin in the Claude plugin marketplace addresses that choice. Its listing opens the description with "Add authentication to any app with Auth0," and says that the plugin "detects your framework" and "scaffolds the right Auth0 SDK integration." Scaffolding means generating the starting structure of the integration.

By the listing's account, then, Priya does not have to match framework to SDK herself: the plugin identifies the framework that the inventory app uses and sets up the Auth0 SDK integration suited to it. She finds the plugin at claude.com/marketplace/plugins/auth0, where the listing has an install option.